The agent's wait, in a Claude Managed Agents session with async tools (beta, select models), lasts until one of three things happens. A script gives output, a script ends, or a message arrives. Scripts are the short programs that the agent writes to call its tools. Once the wait is over, the agent has three options as well: it can respond, it can start more scripts, or it can wait again.